**Faking a thinking stream for unit tests**

*I'm mocking the Claude Messages API's server-sent events. What order should my fixture follow for a `claude-opus-5-6` reply with summarized adaptive thinking?*

A shortened response in which Claude thinks and then answers runs like this:

1. `message_start`
2. `content_block_start`, type `thinking`, index 0
3. `content_block_delta` with a `thinking_delta`
4. `content_block_delta` with a `signature_delta`
5. `content_block_stop`
6. `content_block_start`, type `text`, index 1
7. `content_block_delta` with a `text_delta`
8. `content_block_stop`
9. `message_delta` with `stop_reason` set to `end_turn`
10. `message_stop`

The signature, which the API uses to verify the block's integrity, comes just before the thinking block closes. Real streams can hold more deltas and scattered `ping` events. Add a second fixture without thinking, because Claude decides whether to think.